A student who has never studied landlord-tenant law opens a statute and cannot tell how its parts fit together. He wants an overview first, and he also wonders whether he may cite whatever overview he finds.

The `research-start` skill in Anthropic's legal-clinic plugin, from the anthropics/claude-for-legal repository, builds this into its research roadmap as secondary sources to orient the student. Its example lists a state practice guide on landlord-tenant law (with a prompt to check the clinic library), relevant CLE materials, and law review notes on the specific issue if it is contested.

Their purpose is to give him the framework before he dives into primary sources. The roadmap's label answers his second question: "Secondary sources (for framework, not to cite)."